**`grep 'file store'` on server logs**

`grep 'file store'` picks out the result of the test that a self-hosted Claude Managed Agents server runs on its file store, the storage for the preview Files API, when it starts. The command that feeds the filter depends on the deployment.

Docker Compose:

```bash
docker compose logs cma-server | grep 'file store'
```

Kubernetes:

```bash
kubectl -n cma-server logs -l anthropic.com/role=server --tail=-1 | grep 'file store'
```